Dividing total cost by the sum of input and output tokens gives a cost per token for Claude Code usage. With the three amounts already held in the shell variables `TOTAL_COST`, `INPUT_TOKENS` and `OUTPUT_TOKENS`, the expression is echoed into `bc -l`. That is the method of `fetch-claude-metrics.sh`, the live reporting script in Kashyap Coimbatore Murali's Claude Code ROI guide, which reports the result as `cost_per_token`.

```bash
echo "$TOTAL_COST / ($INPUT_TOKENS + $OUTPUT_TOKENS)" | bc -l
```